**Setup for our MCP tunnel fails with 400 `maximum of 2 non-archived certificates`. I assume I can just revoke the older CA and nothing breaks until the next restart?**

That assumption is risky. In Claude Enterprise, an MCP tunnel holds at most 2 certificates, and revoking a CA (certificate authority) takes effect at once. Any install that still uses the revoked CA starts failing requests immediately, and the failures continue until an Owner adds the CA again or you replace it.

Choose by use, not by age. The Owner and the person who runs the tunnel stack should identify a certificate that no install uses and revoke that one. Then run setup again, or add the cluster or host again if you removed the failed install, and test the tunnel with a tool call.